**Q: My peer set includes foreign companies and mismatched reporting periods. How does the competitive-analysis skill in anthropics/financial-services keep that apples to apples?**

A: It sets data comparability rules for Claude to apply throughout the deck. Under the `competitive-analysis` skill in Anthropic's anthropics/financial-services repository, all competitor metrics come from the same fiscal year, and any exception has to be flagged explicitly, as when one figure is "FY24" and another is "H1 2024". Each metric is also defined the same way for every competitor. For international companies, figures are converted to USD, and the exchange rate and its date are noted so that a reader can see how the conversion was made.